Claude Code's request ordering places rarely changing content first so that prompt caching, which matches the start of a request against recently processed content, can reuse as much as possible. There are three layers. The system prompt comes first and holds core instructions and tool definitions. Project context follows, with CLAUDE.md, auto memory and unscoped rules. The conversation is last and contains user messages, Claude's responses and tool results.